**Opening a reminder without rambling**

Priya keeps the books for a small print shop. Her drafts to one chronically late customer run three paragraphs before they mention money, and she wants to know which details belong up front.

According to the firm reminder example in the invoice-chase skill of Anthropic's Small Business plugin, an effective firm reminder to a repeat late payer states the facts directly. It names four: the amount, the invoice number, the days overdue and the original due date. The sample email, addressed to a made-up customer, covers all four in its first two sentences:

> Invoice #1038 for USD 450 is now 47 days past due. The original due date was March 11.

To follow it, Priya looks up those four items for her customer's invoice and places them immediately after the greeting, ahead of the request for payment.